**Should I retry a 401 with backoff?**

Q: My Go program sets up customer-owned storage via Anthropic's Admin API. Partway through, it hit a 401. I usually wrap failures in retry logic. Good idea here?

A: Get a new token before you send the request again. The `org:admin` access token that Enterprise Frontier Safeguards (EFS, in beta) customer-owned storage requests use is short-lived, and the fix for a 401 error is a fresh one. Put the new token in `ANTHROPIC_AUTH_TOKEN`, where the Anthropic Go SDK picks it up. The same fix applies to cURL, the `ant` CLI, and the other SDKs.

While you're replacing it, confirm that `ANTHROPIC_API_KEY` is unset. The SDK sends the API key when both variables are set, in which case your new token wouldn't be used.